Five helper agents draft the sections of a grant application, and four of them sit idle while the one handling the budget narrative finishes. The nonprofit's developer also discards each helper after its section and briefs a new one from scratch for revisions.

For a multi-agent setup on Claude Fable 5, two changes fit. First, the orchestrator (the agent that coordinates the work) should communicate with its subagents asynchronously instead of blocking until each one returns. Second, subagents should be long-lived, keeping their context from one subtask to the next. The helper that drafted the budget narrative then handles its revisions too. Long-lived subagents save time and cost through cache reads, and they keep the run from bottlenecking on whichever subagent is slowest.